**An unchanged pair diff: miss or wrong diagnosis**

The pair diff is the `prefix_diff.py` comparison of the two Claude API requests where a conversation first broke preserved thinking, the check that ties `thinking` blocks to prior history on models such as Claude Fable 5.2. When a fix changes nothing in the pair diff, there are two explanations. It may be a miss: the slice of test conversations did not exercise that code path, so extend the slice and not the claim. Or the diagnosis of the cause was wrong.